**Q: Does capitalization matter for tool names in the web fetch URL source lists of `anthropic_beta_agent`? I wrote "Web_Search".**

It matters. In the Anthropic Terraform provider's `anthropic_beta_agent` resource, the `only.tools` and `except.tools` lists under `web_fetch.url_sources.server_tool_results` select which tools' results do or do not contribute fetchable URLs. Every entry in either list requires a `name` string, and that string is compared exactly, so upper and lower case letters are different. "Web_Search" is not the same name as "web_search". The names in these lists must be "web_search" or "web_fetch", so write them in lower case:

```terraform
tools = [{ name = "web_search" }]
```